`"permission_policy": {"type": "auto"}`, set in the `default_config` of `agent_toolset_20260401`, lets a tool call in Claude Managed Agents (beta) pause for approval. An unattended run should answer `deny`, and no run should answer `allow` to every paused call. This Python agent on `claude-opus-5-6` applies the policy, disables both web tools and adds an MCP (Model Context Protocol) toolset:

```python
agent = client.beta.agents.create(
    name="MCP Agent",
    model="claude-opus-5-6",
    mcp_servers=[
        {"type": "url", "name": "my-tools", "url": "https://my-mcp-server.example.com/sse"},
    ],
    tools=[
        {
            "type": "agent_toolset_20260401",
            "default_config": {"enabled": True, "permission_policy": {"type": "auto"}},
            "configs": [
                {"name": "web_fetch", "enabled": False},
                {"name": "web_search", "enabled": False},
            ],
        },
        {"type": "mcp_toolset", "mcp_server_name": "my-tools"},
    ],
)
```